**Q: Our team ranges from people who've never touched Zoom's SDK to people building production bots. What should each of us read in the Windows Meeting SDK skill?**

Everyone starts with the SDK Architecture Pattern, according to the learning path in the `zoom-meeting-sdk-windows` skill (partner-built Zoom plugin, Anthropic's knowledge-work-plugins repository). Beginners then follow the Authentication Pattern to join their first meeting and consult Common Issues when problems come up. Intermediate developers, already familiar with SDK basics, learn Raw Video Capture for media processing and keep Interface Methods as a reference. Advanced developers building production bots master the Windows Message Loop guide to understand the async callback flow, then reference the SDK headers directly using the universal pattern.